**I'm new to TRES and trying to figure out where our asset prices come from. How do I look that up, and what should Claude show me?**

The configured pricing source lives in the organization settings of the TRES MCP GraphQL API. It is read with this query:

```graphql
query { admin { organizationSettings { pricingApiSource peggedStableCoinsToFiat { assetName currency } pricingApiSourcePerAsset { assetName pricingApiSource } } } }
```

The tres-settings-management skill in the TRES Finance plugin for Claude Code tells Claude to present three things from the response: the default source (`pricingApiSource`), any per-asset overrides (`pricingApiSourcePerAsset`), and the pegged stablecoins (`peggedStableCoinsToFiat`, each with an asset name and currency).